**Q: Day 1 list in integration-management: what does legal own?**

Seven standard items, according to the integration-management skill, the post-closing M&A tracker in the corporate-legal plugin of Anthropic's claude-for-legal repository. Four are critical priority: filing the entity name change if the acquired entity is being renamed, updating bank account signatories by notifying the bank with closing documentation, executing any IP assignments deferred from closing, and confirming that the D&O insurance tail policy is bound for the acquired entity's directors.

The other three are high priority: notifying the registered agent of the ownership change, transferring domain names and social media accounts, and making Secretary of State ownership notifications where state law requires them. The skill labels all seven legal-owns.